An engineer is moving a meeting-notes product into single-tenant deployments, each holding one company's Claude token. He is about to write a wrapper that stamps every request with extra fields saying who should pay, and he asks whether the wrapper is required.

It's not. With Linked billing, part of the Claude Platform OAuth beta, each linked customer has an OAuth access token that can bill only that customer. On `/v1/messages` and `/v1/chat/completions`, the token alone bills the customer, so he needs neither the `anthropic-user-profile-id` header nor `billing_policy`. In the Anthropic Python SDK, an ordinary call is enough:

```python
client = anthropic.Anthropic(auth_token=customer_access_token)

message = client.messages.create(
    model="claude-opus-5-6",
    max_tokens=1024,
    messages=[{"role": "user", "content": "Summarize these meeting notes."}],
)
```

This request to `/v1/messages` is charged to the company whose token built the client.